# Troubleshooting: the Claude for Government Web import stops or won't start

The web app import copies conversations, projects, and files from Claude for Government Web into Claude Desktop connected to Claude for Government. Four problems can block it.

**The import isn't available.** When **Settings** shows no **Import & export** page, or the page reports that import is off, either the app is out of date or Anthropic hasn't yet enabled the import for your organization. Install the latest Claude Desktop first. If nothing changes, contact your administrator, who can ask Anthropic to enable it. A related symptom is an import dialog without a **Sign in to Claude for Government Web…** button. That means Anthropic hasn't enabled the web app import for your organization, and your administrator can request it.

**The account does not match your organization.** You signed in with a different account or a different organization. Click **Sign in** in the dialog once more, and in the browser tab use your work account.

**Your export exceeds the import size limit.** You have more data than the import can bring over. Update Claude Desktop to 4.29.0 or later and start the import again. Should the message return, your administrator can ask Anthropic for help.

**Not enough disk space to finish the import.** The disk filled up partway through. Free some space and rerun the import. Conversations that made it across the first time are skipped. Before starting, plan for 10 GB free.

For a failure that isn't listed here, try the import again, and contact your administrator if it keeps failing.